When an investigation has progressed far enough that a first memo cut can be written, or when fresh data has been added and an earlier draft needs to be updated, Anthropic's Employment Counsel plugin (`employment-legal`, in the claude-for-legal repository) has a skill intended for that moment. It works from the investigation log, produces or revises the privileged memo, and is called `/employment-legal:investigation-memo`.